A recipe-planning app runs on the Claude API, and its owner plans to deploy it through several clouds too. The developer has begun a lookup table that translates model names per platform and wonders how many rows it needs.

For most platforms, the latest models share one set of IDs:

```
claude-fable-5-2
claude-opus-5-6
claude-sonnet-5-6
claude-haiku-5-5
```

These identify Claude Fable 5.2, Claude Opus 5.6, Claude Sonnet 5.6 and Claude Haiku 5.5 on the Claude API. The same IDs are listed for Microsoft Foundry, Claude Platform on AWS, and Claude Models on Google Cloud, in both its Google managed and Anthropic managed forms. On Foundry, requests send the deployment name, which defaults to the Claude API model ID.

Amazon Bedrock is the exception, with IDs such as `global.anthropic.claude-opus-5-6`, so that is the platform where the lookup table needs different entries.